`ultracode` is a setting specific to Claude Code, reached through the effort menu. Switching it on does two things. It sets the effort level to `xhigh`, and it lets Claude decide automatically when to use a dynamic workflow, an orchestrated run of parallel subagents, to handle the task. Anthropic described it as a new setting in the May 28, 2026 announcement of dynamic workflows.